**Q: Session budgets in the Ruby SDK: which version? Also, is the advisor tool new in that one?**

Session budgets came in version 1.61.0 of the Anthropic Ruby SDK, released on 2026-08-07. That release added support for four things: session budgets, the advisor tool, pinned inference location, and skills auto-loading from GitHub.

The advisor tool was not entirely new at that point. The Ruby SDK had first added it as a beta tool in version 1.32.0 on 2026-04-09, about four months earlier. For session budgets, pinned inference location or automatic loading of skills from GitHub, use 1.61.0 or later.